**Writing our on-call runbook for MCP tunnels: leak versus compromise?**

Claude Enterprise. Which exposures go in which bucket?

**Answer:** Sort incidents by what could have been exposed.

- **Leak:** one kind of token, meaning either the connect token or the setup token, could be exposed. Follow the leak response.
- **Compromise:** both tokens, a private key (your certificate authority's or your server certificate's), or an Owner's account could be exposed. Follow the response for a compromised tunnel.

The compromise cases point toward proxy impersonation. Both tokens let an attacker add their own certificate authority, a private key plus a connect token lets them run a proxy that Anthropic trusts, and an Owner or Primary Owner can create both tokens. A connect token alone allows diverting requests but not reading them.